**A parsed object instead of a JSON string**

No separate JSON parsing step follows the image extraction in the Claude Cookbook LlamaIndex multi-modal notebook of March 8, 2024. After the `AnthropicMultiModal` LLM answered, the Python variable `response` already held a Pydantic object, and `print(response)` gave this:

```
fund='ARKK' tickers=[TickerInfo(direction='Buy', ticker='TSLA', company='TESLA INC', shares_traded=93664, percent_of_total_etf=0.2453)]
```

The nested trade shows up as a `TickerInfo` instance, the Pydantic model for one ticker entry. This object came from calling a `MultiModalLLMCompletionProgram`, LlamaIndex's class for structured output from images, with `response = llm_program()`.